# Built-in tools move, custom tools stay

An agent written with the Claude Agent SDK runs in a process that its developer operates. Claude Managed Agents (beta, header `managed-agents-2026-04-01`) runs the agent in Anthropic's infrastructure. The concepts of agent, tool and session carry over, so porting is largely a matter of finding each configuration object's API-side equivalent. The two kinds of tool, however, respond differently to the change of location.

Built-in tools relocate. Adding `{"type": "agent_toolset_20260401"}` to the agent gives it the same tools, now executing in the session sandbox against `/workspace`. A directory named in `cwd` or `add_dirs` (TypeScript: `additionalDirectories`) was a path on the developer's machine, so its files are instead uploaded or mounted as session resources.

Custom tools remain where they were. The agent receives a description of the tool, while the function continues to run in the developer's process. Consider a Python SDK tool declared with `@tool("get_weather", "Get the current weather for a city.", {"city": str})` and registered in `mcp_servers` through `create_sdk_mcp_server("weather", "1.0", tools=[get_weather])`. Its Managed Agents form is an item in `tools`:

```python
tools=[
    {
        "type": "custom",
        "name": "get_weather",
        "description": "Get the current weather for a city.",
        "input_schema": {
            "type": "object",
            "properties": {"city": {"type": "string"}},
            "required": ["city"],
        },
    }
]
```

What the developer takes on is dispatch. The Agent SDK called `@tool` functions (`tool()` in TypeScript) on its own. A Managed Agents client has to notice each `agent.custom_tool_use` event, call the function, and send the result explicitly.

For Amazon Bedrock, parts of this migration guidance don't apply as written, and Claude Managed Agents for Amazon Bedrock is the place to begin.